**Q: With two servers open in `mcpdo`, can I change which one is the default without firing off a dummy request?**

Yes. `mcpdo connections/use <name>` sets the most recently used connection and sends nothing to the server:

```bash
mcpdo connections/use my-server
mcpdo tools/list      # falls back to my-server on an interactive TTY
```

In `mcpdo`, the experimental MCP Inspector client, the most recently used connection is the one a command falls back to when you give no `@name` or `--conn`. That fallback applies only on an interactive TTY. From a script or agent whose stdin is not a TTY, an unnamed command is still an error unless `MCP_ALLOW_DEFAULT_CONNECTION=1` is set.